# Version comparison: extension controls across Claude Desktop on 3P releases

Administrators of Claude Desktop on third-party (3P) with mixed versions should check three thresholds.

**19.28495.1: where users can add a plugin marketplace.** Before this version, adding one outside **Code** works only on a device that runs tasks in Claude's virtual machine. From this version, running it for Chat's advanced file analysis also qualifies. A device unable to run the virtual machine offers marketplace adding only in **Code**.

**20.10192.0: servers that plugins bundle as `.mcpb` or `.dxt` files.** From this version, either `isDesktopExtensionEnabled` explicitly set to `false` (unset isn't enough) or `isDesktopExtensionSignatureRequired` set to `true` (signed files are stopped too) keeps those servers from starting, even in the organization's plugins. Older devices ignore both keys for plugin files and need `isLocalDevMcpEnabled` or `allowedPluginMcpServers`.

**20.24353.0: marketplace lists.** `strictKnownMarketplaces` or `blockedMarketplaces` in the Enterprise Admin Console's JSON determines which marketplaces users can add. A list saved earlier applies as well, so review it ahead of the update.

**20.24353.0: devices with only the local configuration file.** On such a device, including one where a script copied the file, users can add a marketplace from any public HTTPS address while `allowedEgressHosts`, the list of allowed hosts, is unset or contains only entries for Web Fetch alone or Code sessions alone. For the fetch commands only, the app allows the marketplace's host, the public hosts it names for plugins, and `registry.npmjs.org`. An empty list (`[]`) keeps these hosts closed and also limits Code sessions. Setting `userPluginMarketplacesEnabled` to `false` stops users from adding marketplaces.